A technical writer has drawn a note field and a button in a Claude Code mod. They look right, but she hasn't worked out how to make her code react when someone types or clicks.

Each control in a mod takes callbacks. When the user presses a button, types into a field, or picks from a list, Claude Code calls the control's callback, and it runs in the mod's own module. A `Button` takes `onPress(e)`, and `e.surface` tells her which app the press came from. An `Input` takes `onSubmit(value)`, which gets the text when the user presses Enter, and `onInput(value)`.

```javascript
Input({ key: 'new-note', label: 'Note', value: '', onSubmit: addNote })
Button({ key: 'more', label: 'Add one', onPress: addOne })
```

`addNote` and `addOne` are functions she writes. `Button` works everywhere, while `Input` is available in the terminal, the Desktop app, and VS Code.